**How do I know a Sign in with Claude ID token really came from Anthropic?**

*I'm new to OpenID-style logins. After a user signs in with Claude, my app receives an ID token. What stops someone from handing me a fake one?*

The signature is what protects you. Anthropic signs every ID token issued by a sign-in with Claude, and your app checks that signature to confirm that the token is real. Each signature is made with one of two algorithms, ES256 or RS256. The token's header tells you which one was used: look at its `alg` value. Signing in with Claude is currently a Beta Service, so this behavior can change during the beta.